When a supplier's bid does not follow the format the quote package asked for, the buyer needs a way to ask for it again. Claude drafts that message for the buyer, listing which fields are missing and mentioning nothing about competing bids. It is wrapped between `=== SUPPLIER EMAIL — SENDABLE — <supplier> ===` (or `HELD`) and `=== END ===`. If the supplier restates the bid, the new version receives its own `bid_ref`, which `supersedes` the earlier one. The supplier-quote-request skill in Claude for Manufacturing calls this draft a restatement request.